Suppose a company uses Claude in two ways: through its own Claude Console organization, which has zero data retention (ZDR), and through Microsoft Foundry. The Foundry calls don't inherit that ZDR, and they don't inherit any other data retention setting from the Console organization either. What governs them is the retention configuration that Anthropic sets for the Azure subscription, which is separate from the Claude Console organization's data retention settings.